**Prepending Claude's context to a chunk in Python**

Placing generated context ahead of a chunk takes one expression: `text_from_message(result) + "\n" + text_chunk`. The `result` comes from sending Claude one user message that holds a situating prompt, starting from an empty `messages` list. Helpers supplied by the Claude Academy course on Claude with Google Cloud's Vertex AI (`add_user_message`, `chat`, `text_from_message`) add the message, make the call and extract the text. Together these steps form the contextual retrieval function `add_context`.

```python
def add_context(text_chunk, source_text):
    prompt = f"""
Write a short and succinct snippet of text to situate this chunk within the
overall source document for the purposes of improving search retrieval of the chunk.

Here is the original source document:
<document>
{source_text}
</document>

Here is the chunk we want to situate within the whole document:
<chunk>
{text_chunk}
</chunk>

Answer only with the succinct context and nothing else.
"""

    messages = []
    add_user_message(messages, prompt)
    result = chat(messages)

    return text_from_message(result) + "\n" + text_chunk
```